**Q: Our support tickets come in with barely any detail. Is there a way to have Claude dig into each new one using Fullstory?**

The Fullstory connector's listing on the Claude marketplace suggests a scheduled task for this, called "bug scoping." Claude does three things in that job. It opens the session behind a new ticket, it diffs the screen at the moment it broke (comparing how the screen looked before and after), and it counts who else hit the same bug. Bug scoping is one of three standing jobs the listing proposes, alongside silent-failure watch and opportunity engine.